**Claude Tag: weekly status posts**

Claude Tag, which is Claude added to a team's channel as @Claude, can produce the team's weekly status post. Two things need to be in place: Claude Tag is in the team's channel, and the team's tracker is connected. The team then sets up a routine, which is work that Claude repeats on a schedule. On that schedule, Claude gathers the week's information and posts a draft digest in the channel for the team to read.